**Q: What kinds of authority show up in reports from the CoCounsel Legal plugin for Claude? Just cases?**

Case law is only one of seven categories. The CoCounsel Legal plugin in Anthropic's claude-for-legal repository produces its reports through Westlaw Deep Research, and those reports cite:

- case law
- statutes
- regulations
- administrative materials
- Practical Law
- secondary sources
- current awareness content, including JD Supra

The plugin's README uses the same categories to define when the tool fits: any question answerable from these materials is a candidate for a research run. The reports concern U.S. federal and state law, and they arrive fully cited, with links to the Westlaw and Practical Law sources.